To choose the effort level for a Managed Agents session on Claude Platform, override the model settings of the agent. The technique used in the Messages API, where an effort-only `system` message carrying `output_config.effort` is added to `messages` partway through a conversation, does not carry over. That technique is the beta feature known as per-message effort, and it is unavailable in Managed Agents.